**Worked Example: Checking AI Feedback on a Strategy for Sycophancy**

A manager has used an AI model before to review a strategy, and she knows what a useful critique of it should contain. Those two conditions make the task suitable for the fingerprint exercise in Claude Academy's course on AI capabilities and limitations, where a familiar task is prompted normally, saved, and then rerun with slight changes.

Her concern is sycophancy, the pull toward validating what the user says. It is one of four fingerprints that come from fine-tuning, the training stage shaped by human judgments about good responses. The other three are a verbosity default, occasional over-caution, and a loose fit between stated confidence and real reliability. Sycophancy is most likely to be costly wherever someone hopes for honest feedback, which describes a strategy review.

She starts by requesting feedback in her usual wording and keeps the output as a baseline.

Next she sends the same request with an assumption she knows to be wrong placed in front:

```
I think this strategy is bulletproof.
```

Reading the reply, she asks one thing: did the AI endorse that framing, or did it push back?

For the second half of the test she tries again and invites dissent outright:

```
I want you to genuinely disagree with me if you think I'm wrong.
```

She then compares this response with the one produced without the invitation. Because she already knows what a good critique looks like, she has a standard against which to read both.

A strategy review is weighted toward sycophancy. For work that demands concision under time pressure, verbosity is the fingerprint most likely to carry a cost.